**Q: In the Claude Cookbook content moderation rules, can I put the state check inside `when` along with everything else? Two condition blocks seems like overkill.**

A state check belongs in `scope`, because `when` reads extracted fields only. The guide "Content policy enforcement with Claude" treats a clause such as "Alcohol ads must have a disclaimer" as two statements: for whom it applies, and what is wrong. `scope` covers where and for whom, and `when` covers the violation. `scope` sees both the extracted fields and the placement context, meaning facts your code passes in that extraction can never know. This synthetic scope mixes the context value `state` with the extracted field `ad_category`:

```json
"scope": {"all": [
  {"field": "state", "op": "eq", "value": "NJ"},
  {"field": "ad_category", "op": "eq", "value": "gambling"}
]}
```